A plant with no saved floor layout still gets its daily production report: the map is skipped, a single line says so, and the report carries on. Where a layout has been saved, it sits in the plant profile at `profile_path` under the heading `### Floor layout - <site>`, and it is read once `plant_setup.py find` has fetched the plant setup page. If the `Layout version` line is absent, version 1 is assumed. No run that is unattended writes anything. These lookup rules belong to the floor schematic of `daily-production-report`, a skill in the Claude for Manufacturing plugin.